**Q: I use Sign in with Google for Claude Desktop on Vertex AI. I assumed that login also covered my hooks when they call Google Cloud. Wrong?**

Those calls need separate credentials. Claude Desktop v5.1231.0 (2026-11-10) changed Sign in with Google on Vertex AI, a third-party (3P) deployment option. After the change, hooks, MCP servers on the computer and commands in the Code tab that call Google Cloud need your own Google Cloud credentials on that computer. One way to get them is:

```bash
gcloud auth application-default login
```

The credentials have to be present on the computer where those hooks, servers and commands run.